**A mistyped connection ID still gets HTTP 200**

Sending an ID that doesn't exist to `https://auth.claude.com/v1/oauth/revoke` in Claude Platform OAuth (beta) returns status 200 with an empty list:

```json
{"revoked_connection_ids": []}
```

The identical body appears if the token or ID belongs to another app, if the connection was already over, or if a token was ended while no connection was. Nothing in the reply distinguishes these cases. Evidence that this request ended a connection is that connection's ID, such as `ocon_01HV9Z`, inside `revoked_connection_ids`.